Last year Ravi's team routed the company's Claude Desktop traffic to Amazon Bedrock through a custom address that another department runs. Ravi is now bringing developers' terminals under central management and wonders whether their requests will go straight to the provider.

They will go to the custom address. If **Bedrock base URL** is filled in on the **Connection** page of the Enterprise Admin Console, Claude Code sends model requests there for developers who are signed in to the organization. The same field for another cloud provider works the same way.

Whoever runs that address receives developers' prompts and what signs each request. Before turning on sign-in from Claude Code, Ravi opens **Organization settings > Desktop 3P**, reads the saved base URL, and confirms who operates it and that it's the right destination for terminal traffic.